**Forum thread: "My batch captions ended up on the wrong photos" (Claude API, Ruby SDK)**

**Question.** I sent two caption requests through Message Batches and zipped the replies with my input array. The lighthouse caption landed on the market photo. What did I miss?

**Accepted answer.** Zipping relies on position, and a Message Batch makes no promise about position. Entries come back in any order, so the first reply you read may belong to your last request. The link between a request and its result is the `custom_id` you chose when submitting.

Submission goes through `client.messages.batches.create`, where `client` is your SDK client. Its `requests:` argument is an array of hashes, and every hash holds a `custom_id` plus `params` containing `model`, `max_tokens` and `messages`:

```ruby
photos = { "photo-1" => "a lighthouse at dusk", "photo-2" => "a street market" }

batch = client.messages.batches.create(
  requests: photos.map do |id, scene|
    {
      custom_id: id,
      params: {
        model: :"claude-opus-5-6",
        max_tokens: 16000,
        messages: [{ role: "user", content: "Write a caption for #{scene}" }]
      }
    }
  end
)
```

Save `batch.id` somewhere durable, because processing may last as long as 24 hours. After the batch has ended, loop over the entries and tag each printed line with the ID that the entry carries:

```ruby
client.messages.batches.results_streaming(batch.id).each do |entry|
  result = entry.result
  next puts("[#{entry.custom_id}] #{result.type}") unless result.type == :succeeded

  text = result.message.content.filter_map { |block| block.text if block.type == :text }.join
  puts "[#{entry.custom_id}] #{result.message.stop_reason}: #{text}"
end
```

**Follow-up from the asker.** Why print `stop_reason`? The entry already says `:succeeded`.

**Reply.** That type also covers replies that were refused or cut off. The reply lives in `result.message`, the joined text blocks give you the caption, and `result.message.stop_reason` is what you inspect before publishing it.